`CLAUDE_CODE_AUTO_MODE_SERVER` set to `0` stops being a way to avoid the provider's Auto mode review in Claude Desktop on 3P. After Claude Code's built-in safety check ends on February 16, 2027, sessions ask the provider for the review even with that value. Administrators who rely on the variable to stop Code sessions from sending session details to their provider should turn off **Allow Auto mode** (`autoModeEnabled`) before the check ends.